A mistaken statute number or deadline saved in a clinic's configuration would carry into every output produced afterward, since the clinic's skills all read from one file, CLAUDE.md. That propagation is the stated rationale for having Claude check user-supplied legal facts while setup is still under way, a moment described as among the highest-leverage in the product. The rationale and the instruction come from `cold-start-interview`, the setup skill of the `legal-clinic` plugin for law school clinics, published in Anthropic's anthropics/claude-for-legal repository on GitHub.